`self_hosted` is the kind of environment in which sessions run on a self-hosted Claude Managed Agents server. You create it and deploy workers for it, which are processes that poll the environment for work. Cloud environments aren't an option there: creating one returns a `400` error. Keep one worker polling each environment, because the server lets a session start with no worker, and that session then stalls without an error at the first call that needs one.